**How do I fetch one specific past revision of a memory on Bedrock?**

*I have a memory store on Amazon Bedrock and want to look at one particular entry in a memory's history. What URL do I call?*

Use the Retrieve a Memory Version endpoint, part of the beta Claude API on Amazon Bedrock. It is a GET request:

```
GET /anthropic/v1/memory_stores/{memory_store_id}/memory_versions/{memory_version_id}
```

A memory version is one entry in a memory's history, recording a single change and who made it. The endpoint returns exactly one such version from the memory store that you name in the path. The route goes from the store directly to `memory_versions`, so you supply the store's ID and the version's ID, and the path has no segment for the memory itself.